**When Claude knows a tool failed but not why**

A developer may write a careful explanation in a tool's code and find that Claude never receives it, even though the result is correctly marked as failed through its `isError` field. Claude is then left to guess the cause. In version 2 of the MCP (Model Context Protocol) Python SDK, this is what an ordinary Python exception produces, as in the following line:

```python
raise ValueError("...")
```

To get the explanation through to Claude while keeping `isError` true, the tool should use `raise ToolError("...")` in its place.